**Q: We'd like Claude in Slack to see our code and tickets in one channel, but nothing clinical. What feature handles that?**

Claude Tag (beta), Anthropic's product that brings Claude into Slack as a teammate, handles this with access bundles. An access bundle lets a team connect data sources such as its codebase and issue tracker in one channel while other systems stay out of reach. In Anthropic's September 14, 2026 article on healthcare organizations, the systems left inaccessible were the EHR (electronic health record), clinical systems, and patient communications. Access bundles are one of several admin controls the article listed for keeping Claude Tag out of channels and systems that hold protected health information (PHI).